**My director wants me to explain to the department what would actually be different if we used AI as a group. Will the Claude Academy course on human-agent teams prepare me for that conversation?**

That is one of its stated goals. After finishing "Building Effective Human Agent Teams (Beta)" on Claude Academy, you should be able to explain how work changes when your team moves from single-player AI to multiplayer AI. In the course's terms, single-player mode is asking AI to help you complete tasks, with the AI serving as a trusty assistant, while multiplayer AI resembles building a human-agent team. The course is in Beta and takes 45 minutes across 5 lessons.